**How many cells of a type a slide holds, and how densely**

Lymphocytes, neutrophils, plasmocytes, fibroblasts, eosinophils and cancer cells are the six cell types that Claude can quantify on an H&E slide with the Owkin connector. A researcher who wants the total detected in a slide for one of these types needs the Pathology Explorer feature `count_{cell_type}`. One who wants that type's density per unit of tissue area needs `global_density_{cell_type}`. Pathology Explorer is the Owkin AI agent behind the connector.